One cell is still blank on the handover sheet that Beatriz is writing for a pottery studio's glaze-recipe assistant. The assistant shows the recipe line behind each answer, and the sheet's template asks which endpoint that capability's data handling status refers to.

The capability is citations on the Claude API: given a document, Claude's response includes the passages that support its claims. The data handling information for citations names exactly one applicable endpoint, `/v1/messages`, which is the Messages API. Two statuses go with it. HIPAA is Eligible. Zero data retention (ZDR) is also Eligible, with restrictions that apply to the models designated as Covered Models.

Beatriz writes `/v1/messages` in the cell and notes that the assistant's Python calls to `client.messages.create`, with `"citations": {"enabled": True}` on the `document` block, are Messages API requests.